Claude Console organizations cannot use the Claude API method that reports members' effective spend limits, because it works for Claude Enterprise organizations alone. The method is List Effective Spend Limits, a beta organization endpoint reached at `GET /v1/organizations/spend_limits/effective`. One error code is specific to it and comes back with an HTTP 400 response: in the body, `error.details.error_code` reads `organization_type_not_supported`.